Before planning an integration that retrieves chats or files through the Compliance API, check whether the organization has a parent. Content endpoints depend on a Compliance Access Key, which is created in claude.ai. A Claude Console organization without a parent organization has no way to create that key, so it cannot use the content endpoints. This kind of organization is known as a standalone Claude Console organization.